**Q: I've used several docs integrations before. Am I correct that the Promptless plugin for Claude has tools built around suggestions, including one for getting a diff?**

Yes. The Promptless listing on the Claude marketplace shows four tools with "suggestion" in the name: `search_suggestions`, `get_suggestion_diff`, `update_suggestion` and `close_suggestion`. The diff tool you have in mind is `get_suggestion_diff`. The plugin also lists a `request_changes` tool. Judging by their names, these cover finding suggestions, getting the diff for one, updating it, closing it and requesting changes. They are distinct entries from the tools that act on files, such as `edit_documentation_file` and `write_documentation_file`, which appear in the same Promptless tool list.